# Troubleshooting by observation: four surprises in a Go project's request headers

This entry covers the Anthropic Go SDK and the `ant` CLI in their releases for API version `2026-10-21`. Find the observation that matches yours.

**"`X-Api-Key` vanished from my requests."** That is intended. Keys from `option.WithAPIKey`, `ANTHROPIC_API_KEY`, and `APIKey` in `aws.ClientConfig` (or `ANTHROPIC_AWS_API_KEY`) are now sent as `Authorization: Bearer <key>`. You will still see `X-Api-Key` for `APIKey` in `foundry.ClientConfig` (or `ANTHROPIC_FOUNDRY_API_KEY`). `APIKey` in `bedrock.MantleClientConfig` looks the same as before because it was always a bearer token before this release.

**"I set `X-Api-Key` for my gateway, and `Authorization` shows up as well."** The client found a key in `ANTHROPIC_API_KEY`. Delete the second header explicitly:

```go
client := anthropic.NewClient(
	option.WithHeader("X-Api-Key", apiKey),
	option.WithHeaderDel("Authorization"),
)
```

The C# counterpart is `ApiKey = null` and `AuthToken = null` beside `ExtraHeaders` in `ClientOptions`, which blocks credentials from `ANTHROPIC_API_KEY` and `ANTHROPIC_AUTH_TOKEN`.

**"My hand-set header is missing from the worker's requests."** `environments.WorkPoller` and `environments.EnvironmentWorker` receive their own key, and for that reason they leave a hand-set `X-Api-Key` out of the requests they make. The TypeScript poller and worker likewise skip `X-Api-Key` and `Authorization` default headers.

**"A script that searches `ant --debug` output finds nothing."** The log line changed from `X-Api-Key: <REDACTED>` to `Authorization: Bearer <REDACTED>`. The CLI sends a bearer token both for a key in `ANTHROPIC_API_KEY` and for one piped to `--api-key-stdin`, so search for the new text.